A platform engineer is editing her copy of Anthropic's single agent loop kit and is tempted to type her preferred model's name into a script, along with a table of token costs, so she never has to pass them again.

The kit's CLAUDE.md rules this out: no model ids and no prices go into the kit's code or docs. The model is read from `KIT_MODEL`, and prices are supplied as arguments to `compare.py`. So she sets `KIT_MODEL` and hands her prices to `compare.py` when she runs it.

One exception exists. A record of a run, meaning an example's results and its write-up, names the public model id that the numbers came from. If she writes up a live run of the example, she states which model produced the scores; everywhere else in code and docs, the id stays out.